Civic IQ changes only one thing: the user's own alerts, which it can manage. Everything else it does is read-only, according to its Claude marketplace listing. An alert in Civic IQ is a saved search that emails new results daily or weekly. Its searches of US state and local government data, such as solicitations, meeting signals, contacts and vendor spend, read information without altering it.